**`anthropic-version` and `anthropic-workspace-id` on Get Skill**

`anthropic-version` and `anthropic-workspace-id` are the two headers listed for the Claude API's Get Skill endpoint, `GET /v1/skills/{skill_id}`, which retrieves a single skill by ID. Each header takes a string value, and each is optional. In the example curl requests for this endpoint, the version header is written as `anthropic-version: 2026-10-21`.